**Q: Core building blocks of Claude Managed Agents?**

Anthropic's "Ship Your First Managed Agent" workshop, in the anthropics/cwc-workshops repository, teaches four core resources: agents, environments, sessions and events. All four show up in Part 1, where Claude Code fills in eight functions after the prompt `get the agent online`. Among them are an environment, the agent, a session and the event stream loop. The workshop lists skills, custom tools, multiagent, memory stores, and the sandbox with session outputs as further topics, separate from those four core resources.